A parts coordinator at a machine shop looks up odd part codes in the company's index. She wants her exact spelling kept, short previews, and a limit on how long the server works.

The Glean endpoint `POST /rest/api/v1/search`, described in the enterprise-search skill of Anthropic's anthropics/claude-tag-plugins repository, retrieves ranked results for a query and optional filters. `query` holds the search terms and is required for meaningful results. `disableSpellcheck` stops auto-correction of the query. `maxSnippetSize` is a hint for preview length in characters. `timeoutMillis` is a server-side timeout that yields `408` if exceeded. `pageSize` sets how many results to return, though servers may return fewer. `cursor` is the pagination token, omitted on page 1, and `requestOptions` holds filters and hints.

```json
{
  "query": "brkt xq7",
  "pageSize": 5,
  "timeoutMillis": 5000,
  "maxSnippetSize": 120,
  "disableSpellcheck": true,
  "requestOptions": {"facetBucketSize": 10}
}
```